**Is `stop_reason == "compaction"` enough to detect compaction on a thread?**

*That's my current check on Claude API message threads, and I treat it as proof that a summary arrived.*

It misses cases in both directions. With threshold compaction (the beta `compact_20260112` edit), a thread request halts at the token trigger whether or not a summary gets written. When none is written, the response still has a `compaction` block, but its `content` is `null`. `stop_reason` can still read `"compaction"` then, so that value doesn't prove you have a summary. If safeguards blocked the summary, `stop_reason` is `"refusal"`, and your check never fires. Search the response for the block itself, then inspect `content`. Keep in mind that nothing from the request that hit the trigger was stored by the API.